Getting a basic structure for Model Context Protocol (MCP) extensions in place meant postponing the more complex and debatable questions. Among them were grouping extensions into profiles, declaring dependencies on a core protocol version or on another extension, and advertising changes that an extension makes to the schema. The topics were not judged unimportant, and they could be addressed afterwards. This deliberate scope limit belongs to SEP-2133, created 2025-01-21; as a Final historical record, it does not reflect later protocol changes.